"I clicked approve, so why did it fail?" asked Owen, a junior developer, after a command he had allowed in Claude Code stopped with a file error.

With Bash sandboxing on, a shell command in Claude Code passes through two stages in order:

1. **Permissions** decide whether the command runs. Claude Code checks the permission rules and the permission mode. The Manual permission mode can ask Owen to approve the command, and auto mode can approve it without asking.
2. **Sandboxing** limits the command while it runs. By default, the operating system allows or blocks its file writes, and a blocked write fails with an error. Claude Code also checks the websites and servers the command connects to.

Owen's approval settled only the first stage. The command started, and then the sandbox, a set of operating system limits on a running program, blocked its write.